With the reorganization of a hiking-trail advisor's notes finished, the developer opens the old notes, finds the same duplicates, and wonders where the cleaned-up version went.

A Claude Managed Agents dream (research preview on the Claude API) never modifies its input memory store. It writes a separate one, and the ID is in the dream's `outputs` array (`Outputs` in C# and Go), in the entry of type `memory_store`. With the Python SDK:

```python
output_store_id = next(
    output.memory_store_id for output in dream.outputs if output.type == "memory_store"
)
```

Timing decides what that ID is worth. The entry references a fully populated store once `status` reaches `completed`. The ID appears earlier, shortly after the dream starts `running`, and a `running` dream can briefly report an empty array, so confirm `completed` before relying on the contents.